**Q: My understanding is that superiority trials usually test two-sided and non-inferiority trials one-sided. Does Anthropic's clinical-trial-protocol skill follow that?**

It does. For the primary endpoint in protocol Section 9.1, Statistical Hypotheses, the skill in anthropics/life-sciences has Claude state whether testing is one-sided or two-sided, noting that it is typically two-sided for superiority and one-sided for non-inferiority. The alpha level is 0.05 for two-sided testing or 0.025 for one-sided testing. Claude also states both hypotheses. The null hypothesis (H0) is typically that there is no difference between intervention and control in the primary endpoint. The alternative (Ha or H1) is typically that a difference exists, for superiority, or that the intervention is non-inferior to control, for non-inferiority.